Both callers see no error, yet one edit is gone. In Claude Managed Agents, this happens when concurrent agent updates are applied without any check and the latest write wins. The trade-off is acceptable where a single hand-written sync loop owns the agent, as with a CI script running `agents.update()` over checked-in definitions. The behavior comes from leaving `version` off the update request, `POST /v1/agents/{id}`. Interactive callers are better served by sending `version`, the recommended default, which turns a mismatch into a 409.